**Troubleshooting Claude surveys**

These entries apply to surveys, the in-product question cards that admins can send on Claude Enterprise plans. The feature is in beta and can't be used during the beta by organizations with customer-managed encryption keys (CMEK).

**A colleague can't create or view surveys.** Check the role. Primary Owners, Owners, and Admins can create and view surveys. Someone on a custom role can do so when the role grants Analytics view access.

**A user in the audience hasn't seen the card yet.** The card waits for a natural break. In Cowork it shows up between tasks, and in chat it follows a reply. It will never cut into a running task. Also confirm the survey's status in the Surveys table in the Analytics section, which lists each survey as Live, Scheduled, or Closed next to its audience, window, response count, and response rate. Users see the card when a survey is live.

**A user closed the card and wants it back.** Dismissing the card declines the survey, and each user sees a given survey once. It can help to tell people in advance that the survey takes about 90 seconds and presents one question at a time.

**Users say they can't find a survey by its name.** The name you typed is internal only and is never displayed to users.

**The survey stopped collecting responses.** A survey closes automatically when its end date arrives. An admin can also close it early from the results page.